**Q: What exactly is a "network secret" in Claude Code cloud sessions, and is the key completely hidden from Claude?**

A network secret is an API key or token that you save on an Anthropic-hosted cloud environment so that Claude can call that API. The key is stored outside the session's VM. Once a request has left the VM, Anthropic's agent proxy adds the key if the request is for one of the hosts you listed.

It isn't guaranteed to stay hidden. Sessions can use the key, and they can also read it if the API repeats it in a response. For that reason, save a narrowly scoped key, for example one limited to the calls Claude needs to make.